**Q: Can I treat the replay as a one-time fix? My plan: one 404 on an async result, one new message thread, then no more error handling for that conversation.**

That plan will break. Replaying into a new message thread (the Messages API beta enabled by `message-threads-2026-08-12`) delivers the result that failed, but it promises nothing about the next ones. Two things can still go wrong. The new thread is as short-lived as the old one: it expires 5 minutes after its last request. And on some threads, each continue request that carries a later async result returns `thread_not_found` again.

Keep the replay path active for every result you send, and keep your own copy of the conversation current. If most late results end in a 404, send the conversation without `thread`.